After an hour hunting for a switch that turns on per-agent activity, the developer of a comic-book scripting tool suspects the setting is hidden, or limited to one model.

There is no switch to find. Session threads, where each agent in a multiagent session does its own work, are always on in the Claude Managed Agents API. The feature is in beta on every model, and requests need the beta header `managed-agents-2026-04-01`. Beta headers are how Claude Platform gives access to experimental features and new model capabilities before they become part of the standard API.

With that header on its requests, the tool can read the dialogue agent's events at `/v1/sessions/{session_id}/threads/{thread_id}/stream` and the condensed view of all agents at `/v1/sessions/{session_id}/events/stream`. Choosing `claude-opus-5` over `claude-sonnet-5` doesn't change the beta status.